`created_at` is the primary sort key for List project attachments in Anthropic's Compliance API (Claude Enterprise): entries come back in ascending order, and `id` settles ties. List projects likewise returns results by creation date ascending, which puts the oldest project first. One exception applies to the new projects experience, in which Claude runs a project's work in remote sessions. Attachments of such a project are sorted by file path, so their position says nothing about when each was created.